Nadia is a developer building a journaling app on the Claude API. She has started sketching her own list of safety measures and wonders what Anthropic already documents, including what exists for people in distress who talk to Claude.

Three articles in the Safeguards collection of the Claude Help Center speak to her questions. "API Safeguards Tools" is the one aimed at her work with the API. "Crisis Helpline Support in Claude" covers crisis helpline support within Claude, the topic behind her worry about distressed users. "Our Approach to User Safety" describes how Anthropic approaches user safety overall, which gives context for the other two.

Before extending her homemade list, Nadia should open https://support.claude.com/en/collections/4078535-safeguards and read those three titles.